CodeWords, Agemo's Claude-based platform for building workflow automations through AI chat, is aimed at non-technical professionals. Its users include people in operations, marketing and administrative roles at startups and small businesses. Solopreneurs and freelancers who need powerful automation tools are also among the people that CodeWords serves, according to Anthropic's case study on the product.